A doctoral student named Kwame budgets to the cent, and this month the bill for his web-purchased Claude plan differs from the price that he expected. Before contacting anyone, he wants to know where to look.

The invoice itself usually holds the answer. For Claude Pro, Max, and Ultra plans purchased on the web, there are two most common reasons for an invoice not matching the plan price. One is a plan change in the middle of a billing cycle, which is charged at a prorated amount. The other is a credit or applied balance, meaning credit already on the account, that reduced the amount due. Each is shown as its own line.

Kwame can go to Settings > Billing, click "View" next to the invoice in the Invoices section, and check for a prorated charge or an "Applied balance" line.